A backend developer uses Arch Linux and wants Claude's help with her codebase. A colleague on Ubuntu works with Claude in a desktop window, and she is considering reinstalling her system just to match his setup.

The Claude Code CLI, the command-line form of Claude Code, is the fit. Her colleague's app is the Claude desktop app, whose Linux beta supports only Debian-based distributions, and Arch isn't one. The CLI runs the same Claude Code engine as the desktop app and supports a wider range of Linux distributions. It is also the general alternative for anything not yet available in the desktop app on Linux. She checks the CLI's system requirements and runs it on her existing machine.